**Why the tool loop hands back unfinished work**

A recruiting product uses the Claude SDK's tool runner, the helper that runs tool calls in a loop, to assemble candidate shortlists. The developer turned on the option for continuing paused turns and expected the loop to run to the end, yet some shortlists come back half written.

That option is Resumable Messages (beta, header `resumption-2026-10-08`). The SDK accepts its `resumption` parameter in the beta Messages methods:

```json
"resumption": { "type": "enabled" }
```

Enabling it doesn't by itself make the loop continue. Without automatic resuming, a tool runner stops when the response reaches `max_tokens` or the server timeout. The developer can resume the turn in their own code, or use the SDK's automatic resuming, under which the tool runner resumes a turn on their behalf.